**Q: My remote MCP server exposes a long list of tools, and I want Claude to have just a couple of them. How do I restrict that?**

Build an allowlist. With the MCP connector (the beta Messages API feature for calling remote Model Context Protocol servers), you add an MCPToolset to the `tools` array, switch everything off through `default_config`, then switch on your picks by name in `configs`:

```json
{
  "type": "mcp_toolset",
  "mcp_server_name": "example-mcp",
  "default_config": {"enabled": false},
  "configs": {
    "tool1": {"enabled": true},
    "tool2": {"enabled": true}
  }
}
```

Here `tool1` and `tool2` are enabled, and every other tool on the server stays disabled. The value `example-mcp` is the `name` of the matching entry in `mcp_servers`, so replace it and the tool names with your own.